`POST /v2/change/enqueue` submits a change event to the PagerDuty Events API v2. Deploys and config changes are the examples of change events given by the `pagerduty-api` skill in Anthropic's claude-tag-plugins repository. The body has a `routing_key`, a `payload` object with four fields, and a `links` array. The skill's endpoint reference writes that shape in shorthand, listing field names without values:

```
{"routing_key","payload":{"summary","source","timestamp","custom_details"},"links":[{"href","text"}]}
```